Managing Claude Platform on AWS resources from Terraform takes three pieces of information about your setup: the AWS region of your workspace, your AWS account ID and the workspace's ID. In the Anthropic Terraform provider block they become `aws_region`, `aws_account_id` and `workspace_id`. Together with `platform` set to `"aws"`, they make up the four required arguments:

```hcl
provider "anthropic" {
  platform       = "aws"
  aws_region     = "us-west-2"
  aws_account_id = "123456789012"
  workspace_id   = "wrkspc_01AbCdEf23GhIj"
}
```